A web search that fails still uses up part of the turn's allowance in the Claude Messages API. With a cap of three, two failed searches and one successful search exhaust it. If Claude then calls web search directly once more, the `web_search_tool_result` comes back as an error coded `max_uses_exceeded`. If that fourth call comes from code execution instead, the code execution run ends with an error. The cap is the `max_uses` parameter on the web search tool.